**Q: I'm building an MCP server with webhook events. Can I start POSTing as soon as a client hands me a callback URL? And if another user already verified that URL, can I skip the check?**

No on both counts. SEP-3415, the MCP Events Extension (created 2026-10-05, Final), makes endpoint verification mandatory before delivery is activated. The runtime form is a consent handshake, the same pattern that WebSub, SNS and Event Grid use. It bounds the traffic an attacker can aim at a victim to one POST per `(principal, victim-url)`, where the principal is the authenticated MCP identity that subscribes.

For your second question, the verification cache is scoped per `(principal, url)`. One principal verifying a URL doesn't waive the challenge for a different principal using the same URL.